**Background compaction: which beta header, which platforms?**

*Header name? And does it work off the first-party API?*

Background compaction, which fetches a conversation summary while the conversation continues, is in beta under the header `compact-2026-09-04`. In the Anthropic Python SDK you call `client.beta.messages.create` and pass:

```python
betas=["compact-2026-09-04"]
```

Besides the Claude API, the beta is offered on Amazon Bedrock, Claude Platform on AWS, Claude Models on Google Cloud (Google managed) and Microsoft Foundry. One platform needs a different step: on Amazon Bedrock's `bedrock-runtime`, the feature is reached through the InvokeModel API, and the beta goes in the request body.